Prompt injection is the term for instructions placed in content written by other people, such as email and web pages, that are meant to mislead an AI reading it. Claude Duet, a research preview of Claude running on Claude Opus 5.5, reads this kind of content. It is built to treat what it reads as information and to act on what you ask. No defense is perfect, which is one reason consequential actions in Claude Duet need your approval.